**Q: Once a `clear_at` system message has been cleared, it's dead weight. I delete those from my history to save tokens. That's fine, right?**

Deleting them saves nothing and breaks something. In the Claude API, a turn-scoped system message (sent with `"clear_at": "next_user_message"` under the beta `mid-conversation-system-clear-at-2026-08-21`) renders nothing and costs no input tokens after it clears.

On models with preserved thinking, such as Claude Fable 5.2, the cleared message still belongs to the record that later thinking blocks are checked against. Removing it is an edit to an earlier turn, which invalidates the thinking that came after it. The same goes for rewording an old reminder or regenerating it from your app's current state. Keep every copy you have sent in its original position, byte for byte.